Asking an agent to stop or continue its workflow runs fails with a 400 when a Claude Managed Agents (beta) session has gone idle at its budget. Even a request to stop is a `user.message`, and the session rejects those until the developer raises the budget or removes it. The condition shows up as session status `idle` with `budget_reached`.